**Drug and Device Trials Compared: Product Handling and Compliance in the NIH-FDA Template**

The NIH-FDA Phase 2 and 3 protocol template in the clinical-trial-protocol skill (Anthropic's anthropics/healthcare repository) serves drug trials under an Investigational New Drug (IND) application and device trials under an Investigational Device Exemption (IDE). Several instructions are shared, while others are specific to one kind of product.

| Section | Shared instruction | Examples suited to drugs or biologics | Examples suited to devices |
|---|---|---|---|
| 6.2.2 Formulation, Appearance, Packaging, and Labeling | Describe intervention and control product as supplied, and name the manufacturer. | Details usually come from the Investigator's Brochure (IB) or package insert. | Details usually come from device labeling. |
| 6.2.3 Product Storage and Stability | State requirements such as light protection, temperature and humidity. | Multi-dose vials need stability and expiration time after initial use, such as once the seal is broken. | No device-specific instruction is given. |
| 6.2.4 Preparation | Describe preparation by study staff and/or participants. | Include thawing, diluting, mixing and reconstitution steps. | Include relevant assembly or use instructions. |
| 6.4 Study Intervention Compliance | Define how adherence is assessed and, if applicable, verified. | A participant drug log is an example of a mandatory document. | Use of the device is an example of adherence. |

Thawing, dilution, mixing and reconstitution instructions may sit in Section 6.2.4, as appropriate, or within a manual of procedures (MOP) or standard operating procedure (SOP). For compliance, the template lists plasma assays, electronic monitoring devices and daily diaries as possible means of verification, and it asks every protocol to discuss which documents are mandatory and which source documents or records will be used to calculate compliance.